Interleaved thinking on Amazon Bedrock lets Claude reason between tool calls through the Messages API. It is available for Claude Fable 5.1 and 5, Claude Mythos 5.1 and 5, Claude Opus 5.5, 5, 4.8 and 4.7, Claude Sonnet 5.5 and 5, and Claude Haiku 5.5. Claude Haiku 4.5 is the only beta model there, and it interleaves only with the deprecated extended thinking and the beta. Amazon Bedrock (bedrock-runtime) is a separate platform entry with its own model list.